A charge from your cloud provider is possible when you supply your own key to protect data stored at Anthropic, because the key is kept with that provider. The options for its home are Azure Key Vault, AWS KMS, and Google Cloud KMS. Anthropic's name for this arrangement, where your key wraps its data keys, is customer-managed encryption keys (CMEK).